**`StopFailure` and other Claude Code events that discard hook output**

`StopFailure` is an example of a Claude Code hook event that discards hook output. On such events, Claude Code ignores the JSON a hook prints regardless of the exit code, so exiting 0 doesn't make decision fields take effect. Side-effect fields are the exception: a field like `terminalSequence` still fires even though the rest of the JSON goes unused.